**Q: I'm new to streaming. When I turn it on for the Messages API, do I just get raw chunks of Claude's text to glue together?**

No, the stream is more structured than that. A streamed Messages API response, which you request in Python with `client.messages.stream(...)`, arrives as a series of server-sent events. These are small JSON messages, and each has a `type` field saying what kind of event it is. Types you will see during a tool call include `content_block_start`, `content_block_delta` and `content_block_stop`. This event, for example, closes a piece of the response:

```json
{"type": "content_block_stop", "index": 0}
```